**Back-of-the-envelope estimate: what a long build log adds**

A team runs builds through async tools on the Claude Messages API. Each `run_build` call is answered at once with a `tool_result` of `status: "running"`. The log follows as a late result, which is a second `tool_result` for the same call. The team wants to know why input token counts exceed what their own text explains.

The API contributes text in two places, and the two are counted differently.

| Added text | Where it goes | Input tokens |
| --- | --- | --- |
| Short text from the API | Running results and late results | Counted |
| A short paragraph, possibly added when the wait tool is in `tools` | System prompt | Not counted, but it occupies some of the context window |

For late results there is also a per-line figure: one or two tokens for each line of output. Applied to three logs:

- 50 lines add 50 to 100 tokens.
- 400 lines add 400 to 800 tokens.
- 2,000 lines add 2,000 to 4,000 tokens.

These amounts come on top of the tokens in the log itself, so sending fewer lines lowers both. The system prompt paragraph matters for a different calculation. It is absent from the input token count, yet an application that works near the context window's limit has slightly less room when the paragraph is present.

None of this text is written or parsed by the application. One piece of it may become visible anyway. The text added to results includes a short reference for each async call, and Claude's responses or thinking can repeat it, so users who read them may see it. A reference in some text is no proof that the text is a real result.